**Q: I tried adding a repo in Claude for the first time and got bounced over to GitHub's site. Did something break?**

Nothing broke. Claude's GitHub integration, the feature that lets you add repository files and folders to a chat or a project, requires you to be authenticated with GitHub. Anyone who isn't authenticated yet is redirected to GitHub to authenticate, and that step has to be completed before the integration can be used.

Finish the authentication on GitHub, and you can then add content: choose "Add from GitHub" from the "+" menu in a chat, or "GitHub" from the "+" menu in a project's knowledge section.